**Q: I've had `@anthropic-ai/sdk` installed for a while and sessions work fine, so any version with Managed Agents support should run the reference custom tool loop, right?**

Not necessarily. Anthropic's TypeScript reference custom tool loop for Claude Managed Agents (`client.beta.sessions`) needs `@anthropic-ai/sdk` 1.19.0 or later. Release 1.19.0 was the first with permission policies on custom tools. Under those policies, an `agent.custom_tool_use` event has an `evaluated_permission`: `allow` means run the tool, `ask` means get approval and send a `user.tool_confirmation`, and on a deny the server answers the call itself. Check the version your project has installed, and upgrade if it's below 1.19.0 before adopting the loop.